**Q: A customer's usage has been sliding and I've got a call with them that could get tense. How does the Common Room plugin suggest I handle it?**

The Common Room plugin's call-prep skill calls this a Save/Risk call, and its call-types guide defines the goal as understanding and reversing a negative trajectory. Before the call, pin down the specific decline signals, meaning what dropped and when, and check whether any tickets remain unresolved. During the conversation, the guide advises acknowledging those signals without being defensive and asking questions before presenting solutions. It also says to have a concrete action plan ready.